When a request for a project tag key's values fails with HTTP 400, the status alone does not separate `cmek_key_disabled` from `tag_key_not_list`, since both use it. A third code, `sandbox_egress_restricted`, comes with HTTP 403. General HTTP errors remain possible as well. For List Project Tag Values, in the Claude Admin API's project tags beta for eligible Claude Enterprise organizations, the place to read these three codes is the response body field `error.details.error_code`.